# Keeping Claude Code working when the primary model is overloaded

If the primary model is unavailable or overloaded, Claude Code can move on to backup models, at most three of them, attempted in the order configured. That ability came on June 6, 2026 with version 2.1.166, which also made the command-line flag `--fallback-model` take effect in interactive sessions. The list of backups is configured through the `fallbackModel` setting.